Repair or retire? An owner whose Skill regularly yields poor results from Claude has two repairs available, namely rewriting the instructions and adding validation steps. When updates come and go and the failures remain, deprecation is the indicated action. In enterprise evaluation of Agent Skills, the first situation is called consistently low output quality and the second persistent failures across updates.